Thirty days after service, approximately, is the window for two California filings outside unlawful detainer cases. One is the answer to the complaint, for which CCP § 412.20 / § 430.40 is cited and confirmation is required. The other is a demurrer or motion to dismiss filed instead of answering, with CCP § 430.40 as the cited rule. These are plausibility windows, not holdings, and they appear in the California band file of legal-clinic, Anthropic's plugin for law school clinics.